Keen to finish setup before lunch, a supervisor offers to paste his ERP password into the chat so the assistant can log in for him. The link also seems to need an approval he has no rights to give.

The `onboarding` skill of the Claude for Manufacturing plugin rules out the first idea. It tells Claude never to connect anything on the user's behalf and never to take a credential in conversation. Credentials go into connector settings, so that is where the login belongs.

For the approval, the skill gives a different instruction. Where a connector needs an admin action that the plant person cannot perform, Claude is to say exactly what to ask for and whom to ask. The supervisor leaves with a specific request for a specific person, and nothing in the interview blocks setup meanwhile.